**Q: What's worth putting in CLAUDE.md? Short list, please.**

The update guidelines of the claude-md-improver skill, in Anthropic's CLAUDE.md Management plugin, name five kinds of content worth adding to a CLAUDE.md file:

1. Commands and workflows discovered, so that future sessions don't have to find them again.
2. Gotchas and non-obvious patterns, which prevent repeated debugging sessions.
3. Package relationships, meaning architecture knowledge that isn't obvious from the code.
4. Testing approaches that worked, which establish patterns that work.
5. Configuration quirks, which are environment-specific knowledge.

All five follow from the guidelines' core principle of adding only information that will genuinely help future Claude sessions.